The Claude SDK chooses the beta header for each Claude Managed Agents call according to its type: `dreaming-2026-04-21` for dream calls, `managed-agents-2026-04-01` for session calls and `agent-memory-2026-07-22` for memory store calls. A dream is a research preview job that rebuilds an agent's memory store from past sessions. In the Python SDK, the following call archives a finished dream without naming any header, and the SDK supplies `dreaming-2026-04-21`:

```python
client.beta.dreams.archive(dream.id)
```